**Q: I came across something called SEP-1303 while reading about MCP error handling. What is it, and can I treat it as the rule my server has to follow today?**

SEP-1303 is a Standards Track proposal for the Model Context Protocol (MCP), titled "Input Validation Errors as Tool Execution Errors". @fredericbarthelet authored it, and it was created on 2025-08-05. Its status is Final, and it is preserved as a historical record of the design as it was accepted.

Read it to understand the reasoning behind the design, but don't treat it as the last word on requirements. Protocol changes made after it was finalized do not appear in it. For what an MCP server must do today, the current MCP specification and its changelog are authoritative.